Lucía runs IT for a small architecture firm and is finishing an internal Zoom App. Her backend now receives an authorization code after a user approves access, but she does not yet know how to turn that code into usable tokens.

The Zoom plugin's In-Client OAuth example, in the zoom-apps-sdk skill of Anthropic's knowledge-work-plugins repository, POSTs to `https://zoom.us/oauth/token`:

```javascript
const tokenResponse = await axios.post('https://zoom.us/oauth/token', null, {
  params: {
    grant_type: 'authorization_code',
    code,
    redirect_uri: process.env.ZOOM_APP_REDIRECT_URI,
    code_verifier: req.session.codeVerifier
  },
  headers: {
    'Authorization': 'Basic ' + Buffer.from(
      `${process.env.ZOOM_APP_CLIENT_ID}:${process.env.ZOOM_APP_CLIENT_SECRET}`
    ).toString('base64')
  }
});
```

Four params go with the request: `grant_type` set to `'authorization_code'`, the `code`, a `redirect_uri` read from `ZOOM_APP_REDIRECT_URI`, and the `code_verifier` (the PKCE secret held in the session). The app identifies itself with a Basic Authorization header made by joining `ZOOM_APP_CLIENT_ID` and `ZOOM_APP_CLIENT_SECRET` with a colon and base64-encoding the result.